A vulnerability made public in March 2026 falls after the period that Claude Mythos 5 knows best, even though the model was released that June. Its knowledge is most extensive and reliable through January 2026, and its training data cutoff is the same month. The term for the first of these dates is the reliable knowledge cutoff. Claude Mythos 5 is limited to organizations that Anthropic has verified.